An open-source maintainer notices that jobs on her main branch obtain Anthropic access while jobs on other branches of the same repository do not. She wants to know how the branch name is being compared.

The comparison comes from `match.subject_prefix` on the federation rule, which binds an external OIDC identity to Anthropic. The `anthropic_federation_rule` data source in the Anthropic Terraform provider (public beta) exposes it read-only. Despite its name, the field matches the `sub` claim of the verified JWT (JSON Web Token) exactly, unless the value ends with `*`, in which case it is a prefix match. The documentation's example value is:

```
repo:my-org/my-repo:ref:refs/heads/main
```

That value has no trailing `*`, so only a `sub` equal to the whole string passes. If her rule looks like this, other branches fail. A value ending in `*` would accept any `sub` that begins with the preceding text.